**Hooks skipped for subagents in an added folder (Claude Code)**

You have trusted your workspace in Claude Code, yet the frontmatter hooks of a subagent from another folder's `.claude/agents/` directory aren't running. Check where that folder lives. If it sits outside the trusted workspace's repository, the workspace's grant doesn't extend to its subagent hooks, and you have to trust it on its own. This applies to folders brought in with the `--add-dir` flag.